**A notice about direct messages in a conversation with several people**

Noor, a financial analyst, messages two colleagues and Claude together in Slack to reconcile a forecast. She mentions `@Claude` and receives this:

```text
Your Claude admin has disabled sending direct messages to Claude.
```

She finds it odd, since she isn't messaging Claude alone.

In Claude Tag, this reply means that an admin turned off direct messages, and that setting covers group DMs too. A group DM is a Slack direct message among several people, so adding colleagues doesn't take it outside the setting.

Noor has two ways forward. She can ask her question in a channel instead, or she can ask her admin about turning direct messages on. Starting another group DM won't change the outcome while direct messages are off.